Claude Haiku 5.5 costs $0.10/MTok for input and $0.50/MTok for output in Anthropic's content moderation estimate, where MTok means one million tokens. For 1 billion posts of 100 characters per month, that comes to $2,860 + $750 = $3,610 USD, although actual costs might differ. Being smaller and cost-effective, the model is an excellent choice when costs are a concern. The size of the data to be moderated is an important consideration when selecting among Claude models.